**Following or pinning a subagent's version in Terraform**

Every change to an agent publishes a new version, so a delegating agent either keeps up with those versions or holds to one. With the Anthropic Terraform provider, keeping up means setting both `id` and `version` from the `anthropic_beta_agent` resource. Any apply that modifies the researcher then refreshes the `predefined_agents` list too. Holding to one version means writing a literal `version` in the entry, which pins it there. These rules cover the lists under both `subagents.enabled` and `workflows.enabled`.

```hcl
predefined_agents = [
  # follows the researcher
  { agent = { id = anthropic_beta_agent.researcher.id, version = anthropic_beta_agent.researcher.version } },
  # pinned
  { agent = { id = anthropic_beta_agent.reporter.id, version = 1 } },
]
```